A local stdio MCP server is a program that Claude Code launches as a subprocess on your own machine. MCP is the Model Context Protocol, which lets Claude Code use tools beyond its built-in set. Unlike a hosted server, a local stdio server isn't reached over a URL. It suits tools that depend on local resources, for example a browser, your filesystem or a database socket.